**Briefing for administrators: spending and network behavior in Claude Code 2.1.238 and 2.1.239**

*Cost figures.* From 2.1.239, cost estimates in Claude Code account for the 1.1× US-only-inference premium that applies to data-residency workspaces. The change reaches three places: the `/cost` command, the status line and the `--max-budget-usd` flag.

*Spend limits and retries.* Persistent retry mode, governed by `CLAUDE_CODE_RETRY_WATCHDOG`, used to wait indefinitely for a reset when it hit an organization spend limit or ran out of credits. Version 2.1.239 made it fail at once on those two errors.

*Web sessions.* In Claude Code on the web, 2.1.239 routed requests from Bash and other tools to non-API anthropic.com hosts, such as www and docs, through the session's network proxy. The environment's allowed domains therefore apply to those hosts.

*Self-hosted runners.* Version 2.1.238 gave `claude self-hosted-runner` new options. One controls shutdown:

```
claude self-hosted-runner --defer-shutdown-max-min <minutes>
```

When the runner receives SIGTERM, the termination signal, it continues serving attached sessions, parks whatever remains once the given number of minutes has passed, and exits. Two further flags, `--proxy-authorization-command` and `--proxy-authorization-file`, serve egress proxies (proxies for outbound traffic) that demand a freshly issued `Proxy-Authorization` header on every connection.